Since Claude Managed Agents is a beta, a request sent over raw HTTP states the beta's name as well as an API version. The beta value is `managed-agents-2026-04-01`, and it belongs in the `anthropic-beta` header. The version value is `2026-10-21`, and its header is `anthropic-version`. Both appear in this curl call, which creates an agent on `claude-opus-5-6` with its web tools off.

```bash
curl -X POST https://api.anthropic.com/v1/agents \
  -H "Content-Type: application/json" \
  -H "x-api-key: $ANTHROPIC_API_KEY" \
  -H "anthropic-version: 2026-10-21" \
  -H "anthropic-beta: managed-agents-2026-04-01" \
  -d '{
    "name": "Coding Assistant",
    "model": "claude-opus-5-6",
    "tools": [
      {
        "type": "agent_toolset_20260401",
        "default_config": { "permission_policy": { "type": "auto" } },
        "configs": [
          { "name": "web_fetch", "enabled": false },
          { "name": "web_search", "enabled": false }
        ]
      }
    ]
  }'
```